Teams that need schema-constrained output from Claude can get it as a stable feature on several platforms. On AWS the options are Claude Platform on AWS and Amazon Bedrock, with bedrock-runtime covered as well. For Google Cloud, both variants of Claude Models on Google Cloud qualify, whether Google managed or Anthropic managed. Microsoft Foundry and the Claude API itself complete the list. The feature offered in all these places is called structured outputs.